Review snippets, in the catalog-listings skill of Anthropic's anthropics/commerce-agents repository, are treated as evidence about the item being listed. They arrive as part of the listing record that the merchant agent reads. The skill sets a limit on their use when Claude writes listing copy: a line of review praise stays a review line and does not become a claim in the description.